**One method per tool, and the SDK does the looping**

A Python or TypeScript developer with working desktop or browser automation can supply just the actions, one method for each tool, inside a subclass. The back-and-forth tool loop, the approval callback the developer provides, and any URL and file policies set for the browser are then run by the SDK. This division of labor comes from the beta classes for the computer use tool and the browser use tool, added on October 7, 2026 in Python SDK 1.12.0 and TypeScript SDK 0.132.0.